`claude plugin configure <plugin>` is a Claude Code shell command with two jobs. It shows an installed plugin's `userConfig` options, which are the options declared in the plugin's manifest, and indicates which of them are set. It can also save option values that you pipe in on stdin. The command requires Claude Code v2.1.285 or later, and `<plugin>` must be the full `name@marketplace` id.

```bash
claude plugin configure <plugin>
```